Trust is the reason one healthcare engineering leader gives for returning to Claude even though he also works with other agentic coding systems. He says he knows it will do what he needs, that harder problems keep getting handled, and that each new release he adopted took over a task he had done manually only a month earlier. "The ceiling also keeps moving," said Jordan Christensen, League's SVP of Data and AI Engineering, in Anthropic's Q&A with League.